# Code Review: Dropping a Workflow Run at the Error Event

This Python handler tracks dynamic workflow runs in a Claude Managed Agents session (beta). Such runs are started by the session's agent and reported through `workflow_run.*` events, parsed here into dictionaries.

```python
def on_workflow_run_error(event):
    open_runs.pop(event["workflow_run_id"])
```

**Problem 1: the id can be `null`.** `workflow_run.error` covers two situations: an error in an existing run, and a start that the server refused. When no run was created, `workflow_run_id` is `null`, so this `pop` raises a `KeyError`. One such refusal happens at the limit of open runs, which defaults to 10. Its `error.type` is `max_workflow_runs_error`, a value that no other event carries.

**Problem 2: the error event does not close the run.** When a run ends in failure, `workflow_run.error` comes first and `workflow_run.status_ended` follows with the same error inside `result`. Removal belongs in the handler for the ended event, which is always a run's last status event.

```python
def on_workflow_run_error(event):
    error = event["error"]
    if event["workflow_run_id"] is None:
        print("Start refused:", error["type"], error["message"])
    else:
        print("Run error:", error["type"], error["message"])

def on_status_ended(event):
    open_runs.pop(event["workflow_run_id"], None)
    result = event["result"]
    if result["type"] == "error":
        print("Failed:", result["error"]["type"])
```

The revision reads `type` and `message` from `error`, the same pair that `result.error` holds. It checks `result.type` first, since `completed` and `stopped` results have no `error`, and `workflow_run.status_ended` has no top-level `error` field.